**Landing in the third-party deployment at first launch**

For a user's very first launch of Claude Desktop to open straight into third-party inference mode, the configuration must already be on the device when the app arrives. That sequence applies to the MDM and bootstrap server paths of Claude Desktop on third-party (3P). Configuration also comes first when Anthropic hosts the settings: users install and sign in only after an administrator has saved a configuration in the Enterprise Admin Console.